**Worked example: from a plain request to an approved item in Revnu**

Suppose the owner of a small software business has added the Revnu connector to Claude. Revnu is an AI growth agent to which Claude can hand marketing and sales work.

1. **The request.** The owner types "why aren't signups growing?" The wording is ordinary, and the connector is meant to be used that way. Claude passes the job to Revnu.

2. **The context.** Revnu picks up the job using its own memory of the company, its ICP (ideal customer profile) and what has worked before. It does the work and reports back in the conversation.

3. **The follow-on jobs.** The owner might next ask for blog and social media posts, a Google or Meta ad campaign, or a product launch, all of which Claude can delegate. For people who already buy from the business, Claude can delegate follow-ups, retention and upsell. For search, it can delegate SEO (search engine optimization) and content marketing, along with AEO and GEO (answer engine and generative engine optimization). Revnu's listing says the last two are meant to get a business cited in ChatGPT, Claude and Google AI answers.

4. **The approval.** A blog post to publish, a campaign to launch or a follow-up to send lands in the owner's review queue. The owner opens the Revnu app inside Claude and approves each item there personally.

Eight tools in the connector carry the review prefix: `review_list`, `review_get`, `review_search`, `review_answer`, `review_request_changes`, `review_snooze`, `review_dismiss` and `review_send`.